A numbering `reference` in the `docx` JavaScript library names one independent numbered list. Paragraphs that reuse the same reference continue the count (1, 2, 3, then 4, 5, 6), while a different reference restarts at 1. For this reason the `docx-js.md` tutorial in the resume-generator demo of anthropics/claude-agent-sdk-demos says to give each separate numbered section a unique reference name.

```javascript
new Paragraph({ numbering: { reference: "first-numbered-list", level: 0 },
  children: [new TextRun("Second numbered item")] }),
new Paragraph({ numbering: { reference: "second-numbered-list", level: 0 },
  children: [new TextRun("Starts at 1 again (because different reference)")] })
```